**Q: My privacy-legal config still has `[PLACEHOLDER]` under Outputs. Can I use the policy monitor at all?**

Partly. When the `## Outputs` section of the plugin's config CLAUDE.md contains `[PLACEHOLDER]`, the policy-monitor skill in anthropics/claude-for-legal tells Claude to say that outputs aren't configured yet and to offer a direct-query check instead. For that check, you describe what you're planning to do and it is diffed against your current privacy policy.

The crawl sweep, which scans saved outputs for policy drift, needs an outputs folder path. To enable it, the skill points you to this command, where you provide that path:

```
/privacy-legal:cold-start-interview
```